**Glossary entry wanted: the term for how long sealed data stays**

*Building an internal glossary for Enterprise Frontier Safeguards. What's the proper term for the time the encrypted safety data sits in our bucket, and how long is it? Teams here use Claude Platform and the Anthropic-managed Google Cloud models.*

The term is **retention period**. In Enterprise Frontier Safeguards (EFS), which is in beta, it's the limited number of days that Sealed Safety Data stays in your bucket after you send the request. On Claude Platform it's up to 28 days, and on Claude Models on Google Cloud (Anthropic managed) it's also up to 28 days.

Your glossary will need Sealed Safety Data too: prompts, responses, and model reasoning, encrypted in Anthropic's format for automated safety monitoring. One exception is worth noting: in Amazon S3 on Claude Platform, old versions and some objects stay longer.